**`VaultCreateParams`: the request for a new Managed Agents vault**

`VaultCreateParams` is the Anthropic Java SDK class that describes a vault to be created. In Claude Managed Agents (beta), a vault holds credentials for MCP servers. The builder's `displayName` method labels the vault, and the built object is passed to `client.beta().vaults().create`. Calling `id()` on the result returns an identifier with the `vlt_` prefix.

```java
var vault = client.beta().vaults().create(VaultCreateParams.builder()
    .displayName("Alice")
    .build());
System.out.println(vault.id()); // "vlt_01ABC..."
```